The dashboard for a chain of language schools shows Claude costs per project, but each line is labeled with a string beginning `claude_proj_`. School directors want readable names. The developer tries to look them up with the same head-office key that produced the report and can't.

That key is a parent organization's key, which Claude Platform's Usage and Cost Analytics API lets report across child organizations. Reporting by project is in beta, with the header `analytics-usage-cost-2026-08-24`. A parent key can't call Get Chat Project Usage or Get Project Usage, so it can't supply project names by that route.

Names must come from each child organization's own Analytics API key. The developer keeps the parent key for the combined report grouped with `group_by[]=claude_project_id`, fetches names separately with each school's key, and matches them to the report rows by project ID in the dashboard code.